# Pre-launch checklist for shipping strict tools

Run through these five checks before deploying an application that sets `strict: true` on its tool definitions. That setting enables strict tool use, which makes Claude's tool inputs conform to each tool's JSON Schema.

**1. Confirm the platform.** The feature has stable status on:
- Claude API
- Amazon Bedrock and Amazon Bedrock (bedrock-runtime)
- Claude Platform on AWS
- Claude Models on Google Cloud, in both the Anthropic managed and Google managed forms
- Microsoft Foundry

**2. Confirm the model ID.** It should appear in this list:
- Fable: `claude-fable-5-2`, `claude-fable-5-1`, `claude-fable-5`
- Mythos: `claude-mythos-5-2`, `claude-mythos-5-1`, `claude-mythos-5`, `claude-mythos-preview`
- Opus: `claude-opus-5-6`, `claude-opus-5-5`, `claude-opus-5`, `claude-opus-4-8`, `claude-opus-4-7`, `claude-opus-4-6`, `claude-opus-4-5-20251101`
- Sonnet: `claude-sonnet-5-6`, `claude-sonnet-5-5`, `claude-sonnet-5`, `claude-sonnet-4-6`
- Haiku: `claude-haiku-5-5`, `claude-haiku-4-5-20251001`

**3. Review each schema.** A strict tool's `input_schema` is written in standard JSON Schema, with limitations. Only a subset of the standard is supported, so compare your schemas with that subset.

**4. Look for toolset entries.** If the request includes the computer use entry `computer_toolset_20260801` or the browser use entry `browser_toolset_20260801`, make sure neither carries `strict: true`. Setting it on either one gets the request rejected.

**5. Record what is retained.** Eligibility for zero data retention (ZDR) is qualified, and restrictions apply to Covered Models. Prompts and Claude's outputs are not stored. The JSON schema is the only thing cached, and it stays for up to 24 hours since its last use.